**Q: I'm trying to compare models for a support bot, and I heard Richpanel's numbers on performance and cost are public. Is that so, and where would I look?**

Yes, Richpanel says the data is public, and it points to two pages. One is its AI model leaderboard for customer support, at https://www.richpanel.com/leaderboards/models. The other is its customer support benchmark, at https://www.richpanel.com/leaderboards/support-benchmark. Richpanel is a helpdesk whose customers choose whether their AI runs on Claude, GPT or Gemini, and the company publishes how each model performs and what it costs. For scale, Richpanel reported 735 billion tokens across 12.6 million AI conversations in the 90 days through October 5, 2026.